**Incident review: a false alarm about an internal plugin**

*Summary.* An alert reported that use of our in-house Claude plugin was falling. The plugin worked normally, and the drop came from reporting in the Claude Enterprise Analytics API.

*What we saw.* The Get Plugin Usage endpoint showed less activity under our plugin's name and more under the `plugin_name` value `third-party`. Get Skill Usage returned `null` for `attributed_list_price` on one of our own skills, with a smaller `estimated_overage_spend`. In List User Activity, `distinct_skills_used_count` declined.

*Cause.* On November 20, 2026, the API changed when a chat in Chat and Cowork unified counts as a session. For chats that this change reached, the API did not receive the names of some skills and plugins built outside Anthropic, including an organization's own. Spend for such skills could omit those chats.

*Why the decline had no sharp edge.* The change was rolled out gradually. Existing chats could switch later than new ones and kept the previous rule in the meantime. We couldn't filter the affected chats out, since the API did not show which rule a chat follows, and earlier activity was not recounted.

*Related symptom.* In Get Connector Usage, `individual_auth_distinct_user_count` and `managed_auth_distinct_user_count` were low because they could leave out some users of those chats. On November 23, 2026, Anthropic reported a fix that included most of those users for most organizations. It applied to data from November 19, 2026 (UTC), onward.

*Actions.* We pulled connector data for those days again and added `third-party` to the plugin dashboard. We also widened alert thresholds, because other counts from the connector, skill and plugin usage endpoints could be higher or lower.